**Defining a tool as a Java class in the Anthropic Java SDK**

A tool is a function that Claude can ask your application to run. The Anthropic Java SDK can build a tool's definition from an ordinary class, so you do not have to write its JSON schema by hand. Two Jackson annotations from `com.fasterxml.jackson.annotation` supply the descriptive text: `@JsonClassDescription` explains the tool as a whole, and `@JsonPropertyDescription` explains one parameter, which is a public field.

```java
import com.fasterxml.jackson.annotation.JsonClassDescription;
import com.fasterxml.jackson.annotation.JsonPropertyDescription;

enum Unit { CELSIUS, FAHRENHEIT }

@JsonClassDescription("Get the weather in a given location")
static class GetWeather {

    @JsonPropertyDescription("The city and state, e.g. San Francisco, CA")
    public String location;

    @JsonPropertyDescription("The unit of temperature")
    public Unit unit;

    public Weather execute() {
        return new Weather("27C"); // placeholder value
    }
}

static class Weather {
    public String temperature;

    public Weather(String temperature) {
        this.temperature = temperature;
    }
}
```

Parameters are not limited to strings: `unit` has an enum type with the constants `CELSIUS` and `FAHRENHEIT`. The class can also hold the tool's behavior. Here `execute()` returns a plain `Weather` object whose public `temperature` field carries the answer.

The tool's name comes from the simple class name, changed from camel case to lowercase snake case. `GetWeather` is therefore known to Claude as `get_weather`, and that string appears in Claude's tool calls and is what `toolUseBlock.name()` gives back.

To offer the tool, call `.addTool(GetWeather.class)` on the builder of the beta `MessageCreateParams`, found in `com.anthropic.models.beta.messages`. Send the request through `client.beta().messages().create(...)`, and the reply arrives as a `BetaMessage`.